# Field by field: building a results row for a Claude eval

In the eval layout of the `/claude-api build-eval` workflow, `results.jsonl` stores one JSON object per case. This Python dict shows a row for a Claude app that summarizes bug reports. The lowercase variables hold values the runner collected during the call.

```python
row = {
    "prompt_id": "bug-031",
    "prompt": full_prompt_text,
    "tags": ["crash-report", "hard", "spanish"],
    "meta": {"annotator_note": "copied from old ticket queue"},
    "stop_reason": stop_reason,
    "status": "truncated" if hit_max_tokens else "ok",
    "grade": {"faithful": 1.0},
    "explanation": {"faithful": "Every claim appears in the report."},
    "model": served_model,
    "latency_s": elapsed,
}
```

**Core fields.** Every row has `prompt_id`, the complete `prompt` text, an ordered `tags` list, `stop_reason`, `status`, `grade` and `model`. It also has the side-channel metrics chosen for the eval, which here means `latency_s`.

**`status`.** The value is `ok` unless the response ran into `max_tokens`, in which case it is `truncated`. The report tallies truncated rows and excludes them from its means, so a summary cut off mid-sentence is not scored as a wrong answer.

**`tags` and `meta`.** Position matters in `tags`. The first entry, `crash-report`, is the primary grouping key and becomes a section header in the eval table. `hard` and `spanish` appear as chips beside the prompt in both the eval view and the transcript view. The annotator's note does not help anyone read the score, so it sits in `meta`, which travels with the row and is never displayed.

**`grade`.** Three shapes are accepted: a bool, a number, or a dict mapping metric ids to numbers. When a judge applies a rubric, its reasoning can go in the optional `explanation` sibling, a dict from metric id to string.